A screenwriting desktop tool lets writers log in with their Claude accounts. Its developer notices that the ID token, the token that carries claims about the user, expires 10 minutes after issue, and she considers popping up the login window whenever the backend needs a new one.

Signing in with Claude offers a quieter route, the sign-in connection. It records a lasting link between the app and the writer's Claude account, and through it the app gets new ID tokens without another sign-in. Anthropic creates one when the writer signs in and approves offline access, which lets the app keep its access.

Before building on it, she should weigh its status. Signing in with Claude is a Beta Service: prerelease software under her agreement with Anthropic and the Service Specific Terms. Endpoints, parameters, and behavior can change during the beta, and it might not be suitable for production use.